**Q: I always thought every Claude conversation starts from a blank slate. Is there any way to build up context over many chats?**

There is, on paid plans. If you're on Pro, Max, Ultra, Team or Enterprise, you can use Claude's memory and project summaries to build context across conversations, so a new chat doesn't have to begin from nothing. Those same paid plans also let you prompt Claude to search your previous conversations for relevant information. Separately, every Claude user, paid or not, can rely on Claude remembering what was said earlier inside one chat.